**Frontify plugin: tools for creating and revising assets**

The Frontify plugin, listed in the Claude marketplace on claude.com, names its tools on its listing page. Among them are four tools for creating and revising assets:

```
frontify_create_asset
frontify_create_asset_from_url
frontify_add_asset_revision
frontify_add_asset_revision_from_url
```

The four names form two pairs. One pair concerns creating an asset and the other concerns adding a revision to an asset, and in each pair the second name ends in `_from_url`.